**Confused about terms: is the token budget our harness writes into the prompt the same as "task budgets" in the Claude API?**

No. Task budgets are a beta feature of the Claude API. What your harness writes is plain prompt text that shows the model a budget for the task and how much is left.

The difference matters when you read Anthropic's results for Claude Fable 5.2. On coding tasks at `high` and `xhigh` effort, removing a large budget from the prompt lowered cost with equivalent performance. That testing didn't cover the task budgets feature, so it says nothing about it. For the prompt text, the budget's size changes how much Claude Fable 5.2 spends, so run your tasks without it and compare.